Before publishing hundreds of generated trail descriptions, the developer of a hiking guide app wants a quick command-line printout: one line per trail, showing which request it was and why Claude's response stopped.

The descriptions were submitted through the Message Batches API, which takes many message requests at once. When the batch's `processingStatus` is `'ended'`, the Claude PHP SDK reads the output with this loop:

```php
foreach ($client->messages->batches->resultsStream($batch->id) as $entry) {
    if ($entry->result->type === 'succeeded') {
        echo $entry->customID, ': ', $entry->result->message->stopReason, "\n";
    }
}
```

`resultsStream()` yields one `$entry` at a time. The `if` keeps entries whose type is `'succeeded'` and skips those marked `'errored'`, `'canceled'` or `'expired'`. `$entry->customID` is the label set when the batch was created, and `stopReason` is read from the response message. Lines print in whatever order the results arrive, so the label identifies the trail.